**Q: I assumed the Kolena connector for Claude lets me delete anything I create with it, such as Agents, folders and prompts. Is that right?**

No. Among the 20 tools of the Kolena connector for Claude, the only delete tool is `kolena_delete_prompt`. Agents (Kolena's codified document reviews) and folders have create and update tools in the connector, but no delete tool is listed for either one. The delete tool is one of four that handle prompts:

- `kolena_create_prompt`
- `kolena_update_prompt`
- `kolena_delete_prompt`
- `kolena_run_prompts`

Going by the names, the connector can create, update, delete and run prompts. The last name is plural, `kolena_run_prompts`, while the other three use the singular.